**Regular check routines in Claude Tag**

A regular check is one of the types of routine in Claude Tag. A routine is work that you describe to Claude once and that it then runs on a schedule, posting results in the channel. In a regular check, Claude does three things: it reviews what is pending, it flags anything overdue or at risk, and it surfaces patterns that matter.